A chief legal officer has had his company's trademarks, patents and domains loaded into a new tracker and wants a quick view of what went in and what still needs attention. The `/ip-legal:portfolio` skill in the IP Counsel plugin of Anthropic's claude-for-legal repository shows this summary after its initialise mode writes the `portfolio.yaml` register:

```
Portfolio register initialised.

Assets: [N]
  Trademarks: [N]   ([N registered] / [N pending])
  Patents:    [N]   ([N granted] / [N pending])
  Copyrights: [N]
  Designs:    [N]
  Domains:    [N]

Deadlines computed: [N]
Agent-managed / jurisdiction TBC: [N] — confirm with foreign associates
Unknown (missing key dates): [N] — fill in before relying on reports

Run /ip-legal:portfolio --report to see what's due.
```

The counts by type let him compare the register with what he expected. The agent-managed line shows how many assets to confirm with foreign associates, and the unknown line shows how many need key dates filled in before he relies on reports. The last line points him to the deadline report.